**Selecting blocks by `type` in Python**

Every content block in a Messages API response has a `type`, and code that uses the Model Context Protocol (MCP) connector (beta) should select blocks with it. Position is unreliable: under the `mcp-client-2026-09-15` or `mcp-client-2026-11-21` header, a response can begin with `mcp_tool_listing` blocks, which record each server's tools, so `content[0]` may be one of those. This Python SDK line finds the listing in a response named `first`:

```python
listing = next(block for block in first.content if block.type == "mcp_tool_listing")
```